**"Configuration-Driven Deployment" pattern**

"Configuration-Driven Deployment" is a pattern for Claude Code plugin commands, given as an example in the plugin-dev command-development skill of Anthropic's claude-plugins-official repository. It loads an environment-specific config file dynamically by placing the command's first argument, `$1`, inside the path of an `@` file reference:

```markdown
Deployment configuration for $1: @${CLAUDE_PLUGIN_ROOT}/config/$1-deploy.json
```

The example file, `commands/deploy.md`, sets `argument-hint: [environment]`, so the argument is the environment name. That name determines which file in the plugin's `config` folder the command references.